Step 2 of Claude for Manufacturing's prior-model procedure, defined in `adapt-prior-model.md`, saves the open CAD model under a new name before any parameter is changed. Claude then confirms, with a read-only call and by name, that the active document is the new one, and does so ahead of the first write. From that point every write lands in the new document. Should the prior model still be the active document, Claude is told to stop.